**Q: Watching the Chat SDK × Claude Managed Agents quickstart run, it looks as if the reply text and the live feed of searches reach the browser over two different connections. Am I reading that right?**

Yes. The server holds the Managed Agents session's event stream open, with `event_deltas` token previews always on. Each fragment goes back through `thread.post()` onto the same HTTP response that the browser's `POST /api/chat` request is holding, so the reply types itself out.

The live feed travels separately on `/api/activity`, a server-sent events (SSE) stream fed by `TurnHooks.activity`. It carries the tool calls and thinking, with entries such as `web_search: ...`. The analyst producing both is an Opus agent equipped with web search and fetch.